# Troubleshooting: a shared connector stopped working on an artifact

**Symptom.** A member turned on Live sharing for a connector (MCP server) on an artifact, which the Compliance API logged as `claude_artifact_connector_share_created`. The approved calls used to run with that member's access whenever others viewed the artifact, within the organization's sharing settings. Now they don't.

**First check.** Query `GET /v1/compliance/activities` for `claude_artifact_connector_share_revoked` and look for the matching `claude_artifact_id` and `mcp_server_id`. Such a record means that the artifact stopped running the connector's calls with the sharer's access. It names the sharer in `shared_by_user_id` and the revoker in `actor`, which is the system if the sharer was found to have only view access.

**If a record exists,** read `reason`:

- `withdrawn`: the sharing member, or someone able to edit the artifact, withdrew the share.
- `replaced`: a newer share of a connector with the same name on this artifact took over. It came from another member, or from the same member after connecting the connector again.
- `sharer_lost_edit_access`: the sharer can still view the artifact but can no longer edit it. This is recorded when the artifact is next opened, so the activity can be later than the access change.

The value `unspecified` is never emitted. Values may be added over time, and an unrecognized one should be read as `withdrawn`.

**If no record exists,** the share may have stopped, for a time or for good, in a way that produces no revocation activity. Examples to check:

- The artifact was deleted (look for `claude_published_artifact_deleted`).
- The member removed the connector, or the member's account was removed.
- The sharing member has not opened the artifact for a long time.
- The sharing member no longer has direct access to the artifact.
- An administrator turned Live sharing off.